**Building a help bot on Claude. It should answer from our handbook only, not from whatever it learned elsewhere. How?**

Say so explicitly in the prompt. The technique is called external knowledge restriction: you instruct Claude to use only information from the documents you provide and not its general knowledge. It is one of the advanced methods for reducing hallucinations, meaning output that is factually incorrect or at odds with the given context.

```text
<documents>
{{DOCUMENTS}}
</documents>

Answer using only information from these documents. Do not use your general knowledge.
```

Here `{{DOCUMENTS}}` is a placeholder for your handbook text. The instruction has two halves, what to use and what to leave aside. It reduces hallucinations rather than ruling them out, so keep validating critical information.